**Q: Before I ask infra for hosting: what must the endpoint behind Claude's Inference hooks look like? I usually prototype webhooks through a tunnel.**

Drop the tunnel for this one. Anthropic's network policy blocks reverse-tunnel hosts such as ngrok and similar services, so they aren't supported for Inference hooks, testing included. Put your AI security server, the service that returns allow or deny verdicts for your Claude Enterprise organization, on a domain you control.

Ask infra for the following:

- An `https://` URL on port 443.
- A publicly routable host.
- A direct answer at that URL. Redirects are not followed and count as failures.

Your application has one matching duty: every verdict has to come back with HTTP status 200.